An alerting rule at a brewery-tour booking assistant pages the on-call engineer with one word, `unauthorized_client`, whenever trading an approval code for tokens fails. The engineer then clicks through every settings screen, guessing.

Adding `error_description` to the alert narrows the search. For this code-exchange error in Claude Platform OAuth linked billing (beta), the text `the client is not registered for this grant` means the app has no operator service account, so choose one in the Claude Console. A description that names a workspace problem points to a default workspace that is missing or archived, or to an operator service account that isn't a member of it.

The Console may also say that the service account no longer exists, which is handled as a change of service account. Any other cause goes to Anthropic support, or to your Anthropic account team if you have one.